**Has Anthropic published advice on building Claude apps that don't fall behind as the models improve?**

Yes. On April 2, 2026, Anthropic published a Claude Platform article titled "Agent Harness Design: 3 Patterns for Harnessing Claude's Intelligence." An agent harness is the software scaffolding around a model: the loop, tools, context management and guardrails. The article recommended three patterns for teams whose applications need to keep pace with Claude's evolving intelligence while balancing latency and cost:

1. Use what Claude already knows.
2. Ask what you can stop doing.
3. Carefully set boundaries with the agent harness.

Its headings put these as leaning on the model rather than the harness, stripping the harness down, and setting boundaries carefully in harness design.